The Go SDK repository and the relevant documentation page are the authority on Go bindings for Claude Managed Agents. They settle what a method, namespace, type or field is called and how it behaves. A cURL request shape is not a reliable guide to those names, and neither is Anthropic's SDK for another language. An unfamiliar binding should be looked up in one of those two places instead of guessed.